**Porting our self-hosted Claude Managed Agents sandbox image from Python to TypeScript. Python cancels an asyncio task on shutdown; what plays that role in Node?**

An abort signal does. `EnvironmentWorker`, the SDK class that runs a session's tools inside your container, accepts `signal` in its TypeScript options object. Pass it `controller.signal`, then have one-time `process.once` handlers for `"SIGTERM"` and `"SIGINT"` call `controller.abort()`:

```ts
const controller = new AbortController();
process.once("SIGTERM", () => controller.abort());
process.once("SIGINT", () => controller.abort());

await new EnvironmentWorker({
  client,
  workdir: "/workspace",
  signal: controller.signal,
}).handleItem();
```

Here `client` is your Anthropic SDK client. `handleItem()` services the one work item already claimed for this container and finds its IDs and secret in the forwarded `ANTHROPIC_*` variables. The handlers matter because the worker registers none of its own, and aborting is what lets a stopped container still upload the agent's memory changes.